SNOMED CT codes 408729009 (finding context), 408731000 (temporal context) and 408732007 (subject relationship context) are situation-with-explicit-context attributes. A three-axis assertion model that records a finding's presence, temporality and experiencer maps directly to them, according to the assertion-classes reference of clinical-note-extract, a skill in the healthcare plugin of Anthropic's anthropics/healthcare GitHub repository that extracts structured data from clinical notes.